A developer building a code-review bot watches it wander through a repository for dozens of tool calls. She wants to tell Claude up front roughly how many tokens the whole job should take, so that it wraps up with a summary instead of being cut off mid-action.

Task budgets on Claude Platform fit this goal. A task budget tells Claude how many tokens it has for a full agentic loop, counting thinking, tool calls, tool results and output. Claude receives a running countdown and paces its work against it.

Three conditions apply before she builds on the feature. Task budgets are in beta. They work only on select models, such as Claude Opus 5.6 on the Claude API. They are offered only through the Messages API, where she sets `output_config.task_budget` and sends the beta header `task-budgets-2026-03-13`.